# Annotated snippet: watching an outcome from the Python SDK

A small monitoring script checks on a Claude Managed Agents session that is running an outcome, meaning the agent is iterating toward a rubric that a grader scores. The feature is in beta.

```python
session = client.beta.sessions.retrieve(session.id)

for outcome in session.outcome_evaluations:
    print(f"{outcome.outcome_id}: {outcome.result}")

files = client.beta.files.list(scope_id=session.id, betas=["managed-agents-2026-04-01"])
```

**Note 1: the header value.** The string `managed-agents-2026-04-01` is the beta header that outcomes require. Headers of this type give access to experimental features and new model capabilities that are not yet part of the standard API. It is passed explicitly in the last line because filtering the Files API list by `scope_id` needs it.

**Note 2: the endpoint behind the first call.** Retrieving the session polls `GET /v1/sessions/{session_id}`. The `/v1/sessions` path is one of three covered by the Managed Agents data handling terms, along with `/v1/agents` and `/v1/environments`. Requests to these paths are not HIPAA eligible. They are also not eligible for zero data retention (ZDR), unless the deployment is self-hosted Managed Agents under Legacy ZDR.

**Note 3: what polling cannot do.** The loop only reads. It prints `pending`, `running` or `evaluating` until an evaluation completes, and then a result such as `satisfied`. To change course in the middle of a run, the script needs the session event stream, which handles sending events, streaming responses, and interrupting or redirecting a running session. A `user.message` event steers the work, and a `user.interrupt` event pauses the current outcome. Listening on that stream for `span.outcome_evaluation_end` is also an alternative to polling.